Enterprise Frontier Safeguards and Enterprise Data Controls remove the need to request Access Transparency, Anthropic's audit record of human access to an organization's data by its personnel. For an organization that has either one, Access Transparency turns on automatically for a workspace when certain steps are taken in that workspace. This applies on Claude Platform, Claude Platform on AWS and Claude Models on Google Cloud (Anthropic managed).